# Thinking blocks on Claude Sonnet 5.6: where they go and what they cost

Thinking is always on in Claude Sonnet 5.6, so Messages API conversations accumulate thinking blocks, the content blocks that carry the model's reasoning. Four properties determine how an application should treat them.

**Timing.** A thinking summary from Claude Sonnet 5.6 is delivered only once the reasoning has ended. An interface that streams summaries should show progress by other means or switch to thinking titles, which are in beta. With LiteLLM, or any client that waits for text, guard against timeouts during thinking.

**Cost.** Thinking from earlier turns remains in context and is billed as input. Teams arriving from Claude Sonnet 4.5, Claude Sonnet 4 or Claude Haiku 4.5 gain a larger context window and output limit, yet their long conversations can cost more.

**Account.** A block is usable only in the account that produced it or in a linked account. Anywhere else, the API drops it, so replay a stored conversation through its original account. This rule is new for code written for Claude Sonnet 5, Sonnet 4.6, Sonnet 4.5, Sonnet 4 or Haiku 4.5.

**Model.** Portability differs by direction:

| Direction | Reasoning carries over |
| --- | --- |
| Into Claude Sonnet 5.6 | Only from Claude Sonnet 5.5 or earlier, Claude Opus 5.5 or earlier, and Claude Haiku 5.5 or earlier |
| Out of Claude Sonnet 5.6 | Only to Claude Opus 5.6 |

A conversation that leaves and later comes back loses nothing of its own, because Claude Sonnet 5.6 reads its blocks again. For any switch by a router, rollback or fallback, send the complete history. The API removes the blocks that the target model can't read and charges nothing for them.